**Turning off "Public projects" in a Claude organization**

"Public projects" is an organization setting on Claude Team and Enterprise plans for classic projects that are open to everyone in the organization. Turning it off for the organization makes existing public projects private. People who had access only because a project was public lose that access. Those projects remain private even if sharing is turned back on later.